An online furniture shop runs its product-description generator through a busy Claude Platform workspace. The shop already keeps encryption keys in its own key management service and wants one of them to encrypt this data too. The developer has scheduled a verification step five minutes after the switch.

A customer-managed key, also called CMEK, fits this goal. It is an encryption key in your own key management service that encrypts your data. When you don't attach a key of your own, Anthropic encrypts your data with an Anthropic-managed key.

Five minutes is too tight for the check. On a workspace that already serves traffic, a customer-managed key can take up to a day to take effect, so the verification should allow for a full day. Attaching a key is also permanent and turns off some features, so the developer should check what is turned off before attaching it.